**Carrying an agent's level and pin into a session with its own model settings**

To preserve an agent's effort level and geography pin while a Claude Managed Agents session supplies its own model configuration, copy both values into the object the session sends. Nothing is inherited from the agent's `model` object, which gets replaced whole, yet whatever the new object states is honored. An agent at `high` effort pinned to `"global"` keeps both in the session if the per-session `model` override repeats `effort` and `inference_geo`:

```json
{"id": "claude-opus-5-6", "effort": "high", "inference_geo": "global"}
```